Suppose a user supplies a real creator selfie or lifestyle photo, keeps the video segment in the same setting, needs just one local change (a product in hand, a different pose or a changed state), and wants the result to pass as a real social post rather than an AI-generated render. Those conditions describe when Claude should default to an edit-style prompt, one that alters the photo instead of composing a new frame, under the avatar reference of the QuickDesign skill in anthropics/claude-plugins-community.